**`github.com/pydantic/httpx2`**

`github.com/pydantic/httpx2` is the home of `httpx2`, the HTTP dependency of the `anthropic` Python SDK 1.x for the Claude API. Pydantic publishes the package, which is the maintained fork of `httpx` by its original author and is on the 2.x version line. Reviewers and supply-chain scanners flag unfamiliar package names as possible typosquats (imitations of a well-known name); for `httpx2` that warning is a false alarm.